Contract renewal season has arrived, and a contracts administrator needs a community skill that he switched off in the spring. He asks a colleague which command turns it back on.

It is the same command he used to turn it off. In the legal-builder-hub plugin of Anthropic's claude-for-legal repository, a skill disabled with `/disable` is re-enabled by running that command again with the same skill name:

```
/disable [skill name]
```

This works because disabling is a rename: `SKILL.md` became `SKILL.md.disabled`, while the skill's files, references, templates and config stayed in place. The workflow in `skill-manager`, the reference skill that holds the detailed procedures, recognizes a skill that is already disabled and flips the rename back. The administrator has to supply the same name he gave originally.